Two new Claude apps now exist in the Microsoft tenant of a regional library system, added by Farah, its Global Administrator, who has no Claude account. Librarians still can't link their work accounts, because the Microsoft 365 connector's apps need her consent too.

She finds the Directory (tenant) ID in **Entra admin center > Overview** and puts it in place of `YOUR_TENANT_ID`. In her browser she opens the link for M365 MCP Client for Claude:

```text
https://login.microsoftonline.com/YOUR_TENANT_ID/adminconsent?client_id=08ad6f98-a4f8-4635-bb8d-f1a3044760f0
```

Then she opens the link for M365 MCP Server for Claude:

```text
https://login.microsoftonline.com/YOUR_TENANT_ID/adminconsent?client_id=07c030f6-5743-41b7-ba00-0a6e85f37c17
```

The consent screen lists every permission the connector requests, including the ones that let Claude change content. Farah reviews them and selects **Accept** for each app.